# Worked Example: A Weekly Return Rate for ShopCo

Anthropic's `data-context-extractor` skill (in the `data` plugin of anthropics/knowledge-work-plugins) comes with a sample generated skill for the fictional company ShopCo on Snowflake. Its reference file `references/orders.md` describes the table `FCT_ORDERS`: location `SHOPCO_DW.CORE.FCT_ORDERS`, one row per order, primary key `order_id`, hourly updates with a 15 min lag, and partitioning by `order_date`. A Column/Type/Description/Notes table, the relationships to other tables and sample queries follow. This is the sample query:

```sql
SELECT
    DATE_TRUNC('WEEK', order_date) AS week,
    COUNT(*) AS total_orders,
    SUM(CASE WHEN return_amount > 0 THEN 1 ELSE 0 END) AS orders_with_returns,
    DIV0(SUM(CASE WHEN return_amount > 0 THEN 1 ELSE 0 END), COUNT(*)) AS return_rate
FROM SHOPCO_DW.CORE.FCT_ORDERS
WHERE order_status NOT IN ('TEST', 'CANCELLED')
  AND order_date >= DATEADD(MONTH, -3, CURRENT_DATE())
GROUP BY 1
ORDER BY 1
```

Because each row is one order, `COUNT(*)` counts orders. The ratio uses `DIV0`, one of two safe-division functions in the skill's dialect notes, which say that `DIV0(a, b)` returns 0 and `DIV0NULL(a, b)` returns NULL. The weekly bucket and the three-month window use two of the date functions that the notes list as `DATE_TRUNC('MONTH', date_col)` and `DATEADD(DAY, -1, date_col)`. A third listed function, `DATEDIFF(DAY, start_date, end_date)`, does not appear in this query.

The query's `WHERE` clause removes only test and cancelled orders. The skill's Standard Filters are broader, and `SKILL.md` says to apply them always unless explicitly told otherwise. They come as copy-paste SQL that drops test, internal and employee orders and, for revenue metrics, cancelled and fraudulent orders as well.